Reviewers at a wind-farm developer want to inspect a turbine-report plugin's next build before staff receive it, but their nightly list shows only details of the current one. In the Plugins API for Claude Enterprise organizations, a plugin's `reach` (how far it reaches on members' machines and beyond) and `content_scan` (its scan result) describe the served version alone.

A newer, unserved version exists when `latest_version_id` differs from `served_version_id`. In that case, list the versions and apply the same flagging tests to them:

```
GET /v1/organizations/plugins/{plugin_id}/versions
```

Download the served version of each flagged plugin, and also any unserved version that meets one of the tests, putting the relevant version's ID in the path:

```
GET /v1/organizations/plugins/{plugin_id}/versions/{version}/content
```

Both `GET` calls accept an Enterprise Admin API key with the `read:plugins` scope.